**`/btw` in Claude Code**

The `/btw` command answers a quick question during a Claude Code session and adds nothing to the conversation history. It's one of the smaller controls for steering a session. Use it when something brief comes up in the middle of a task and you want an answer without the exchange becoming part of the history that the session carries.